Noor built a set of regular expressions that pick apart the error text from failed tool calls, and they keep missing cases. Her handler is a Claude Code `PostToolUseFailure` hook, which runs when a tool fails after it has started executing.

The trouble is the field she is parsing. The `error` string is generally the same text that Claude receives as the failed tool's result, and its format changes with the tool and with the kind of failure. It is not a stable format.

Noor's logic should rest on three things: `tool_name`, the optional `is_interrupt` boolean, and the `Exit code N` first line, which Bash and PowerShell commands produce when they ran and exited. Given `"error": "Exit code 1\nError: Cannot find module 'express'"`, she branches on the first line and passes the remainder along as display text, for example in a log entry.